An engineering manager must take a new agent from unknown network needs to a fixed production setup, without opening everything first.

The openshell-policy reference in anthropics/claude-quickstarts lays out six steps:

1. A person signs the boundary, `ceiling.yaml`, with `agentpolicy ceiling sign`. Claude may draft it, but signing stays human.
2. Agents start minimal, with `base.yaml` plus an empty `policy.yaml`, while denials are captured.
3. `grow` proves each candidate policy against base + ceiling before anything else.
4. A Claude reviewer (`review.mode: claude`) approves, narrows or rejects. This reviewer is optional.
5. `shrink` revokes unused grants and `promote` seeds the next run. Each is proved, and each is a diff that a person merges.
6. The result is frozen for production with `proposals: false`, `check` in CI and the dispatcher's proofs.

The ceiling is the most network access that kind of agent may ever hold.